A request for quote may come without a contact, a customer reference or a deadline, so the claude-for-manufacturing intake form lets `contact`, `rfq_reference` and `response_deadline` be null. If the request revises an earlier one, the optional `supersedes_rfq` records that. What the form cannot go without is the contract version, the plant that would build the work, the customer, the time of receipt, the list of files (name, type, page count) and the origin of each field. These are the required header fields `contract_version`, `site`, `customer`, `received_at`, `source_documents` and `field_sources`.